**Self-test: staging files and getting a token for Managed Agents**

These exercises cover Claude Managed Agents (beta header `managed-agents-2026-04-01`) with one self-hosted sandbox per session, launched by a spawn script or the SDK poller. Try each one before reading its solution.

**Exercise 1.** Using the Python SDK, create a session for `agent` in `environment` that records `s3://my-bucket/data.csv` under the key `input_file`.

*Solution.* Pass the location in `metadata`, which puts it on the session from the start:

```python
session = client.beta.sessions.create(
    agent=agent.id,
    environment_id=environment.id,
    metadata={"input_file": "s3://my-bucket/data.csv"},
)
```

**Exercise 2.** A colleague runs that code and declares file staging finished. What is missing?

*Solution.* The second half of the job. Session-creation code only writes the reference. The spawn script or `--on-work` handler, meaning the code that launches the sandbox once work has been claimed from the queue, must still retrieve the session, read `input_file` from its `metadata` and stage the file. Anthropic doesn't mount it.

**Exercise 3.** You want to create a similar session with cURL and an access token. Name the two steps that produce the token, and the scope involved.

*Solution.* Begin by setting up Workload Identity Federation, leaving the scope at its default of `workspace:developer`. Then exchange your workload's identity token for an access token. If you put the token in `ANTHROPIC_AUTH_TOKEN`, do so only in the shell that runs cURL, since the variable takes precedence over federation settings.